Gustav, a product manager at a design-tool company, wants to place his rivals on a four-box grid but is stuck on how to label the sides. The competitive-brief skill (`/competitive-brief`) in the marketing plugin of Anthropic's knowledge-work-plugins repository suggests five common axis pairs for its positioning map, a 2x2 matrix of competitors:

- **Price vs. Capability**: low cost / basic vs. premium / full-featured
- **Ease of Use vs. Power**: simple / limited vs. complex / flexible
- **SMB Focus vs. Enterprise Focus**: self-serve / individual vs. sales-led / team
- **Point Solution vs. Platform**: does one thing well vs. does many things
- **Innovative vs. Established**: new approach vs. proven track record

The skill's rule is to use the two most important dimensions for the market. Gustav picks those that matter most to design-tool buyers, then looks for an underserved quadrant or the one where his differentiation is strongest.